Because every lesson in Anthropic's five-lesson "Real world prompting" course builds on key concepts from previous lessons, the order of study matters. Anthropic therefore advises working through the course, which lives in the anthropics/courses repository on GitHub, from its start. The lesson that stands at that starting point, listed first in the table of contents, is "Prompting recap".